**Which MCP servers does an inline agent get? I never wrote a definition for it.**

It gets the ones belonging to the agent that the session runs. In Claude Managed Agents (beta), MCP servers are scoped to the agent: every agent definition declares its own servers and tools. A predefined agent, one you created and listed, therefore works with whatever its own definition declares. An inline agent is defined on the fly by the session's agent or by a workflow and is never saved, so there is no definition for it to draw on. It uses the MCP servers and tools of the session's agent instead. Inline agents are controlled under the `multiagent_20261001` type, which is not available on Amazon Bedrock.